**`MessageStream#request_id` and `#workspace_id` (Anthropic Ruby SDK)**

`request_id` and `workspace_id` each read one response header of a streaming request in the Anthropic Ruby SDK. `request_id` returns the `request-id` header, and `workspace_id` returns the `anthropic-workspace-id` header. Either method returns `nil` when its header is absent. Both are called on the `MessageStream` that `client.messages.stream` returns.

```ruby
stream = anthropic.messages.stream(
  max_tokens: 1024,
  messages: [{role: :user, content: "Say hello there!"}],
  model: :"claude-sonnet-5-6"
)
p(stream.request_id)
p(stream.workspace_id)
```